# Choosing modifiers for Claude Code shortcuts that work on every machine

If you use one `~/.claude/keybindings.json` on several operating systems, terminals or keyboards, the modifier you pick decides how far a Claude Code binding travels.

| Name in the file | macOS | Windows | Linux |
| :- | :- | :- | :- |
| `ctrl`, `control` | Control | Control | Control |
| `shift` | Shift | Shift | Shift |
| `alt`, `opt`, `option`, `meta` | Option | Alt | Alt |
| `cmd`, `command`, `super`, `win` | Command | Windows key | Super |

**The binding must work in any terminal.** Choose `ctrl` or `meta`. Join the modifier to its key with a plus sign: `ctrl+k` is Ctrl+K, and `meta+p` is Option+P on a Mac and Alt+P on other systems.

**You want Shift involved.** The same separator applies. `shift+tab` uses Shift alone, and `ctrl+shift+c` combines two modifiers in one keystroke.

**You want the Command, Windows or Super key.** Check the terminal first. Claude Code sees this group only where the terminal reports the Super modifier, for example with the Kitty keyboard protocol or xterm's `modifyOtherKeys` mode. Most terminals don't send it.

**Your layout types non-Latin characters.** Keep the key names of Ctrl shortcuts in Latin letters regardless of what the active layout produces.

**Your layout rearranges Latin letters, as AZERTY does.** Pick the key by the letter that it types, because that letter is what Claude Code matches. Pressing Ctrl with the key labeled A on an AZERTY keyboard triggers `ctrl+a`.